A progress update, in async tools on the Claude Messages API (select models, including Claude Sonnet 5), is defined through two other terms. The first result of a tool call is the one placed in the `user` message immediately following the call. A late result is any result for that same call sent afterward. When a late result is also a running result, that is, a `tool_result` block with `status: "running"` that leaves the call open, it is a progress update.